A Claude Tag setting can get its value from a Slack channel in three ways: from the channel being read, from the parent that a code channel was started from, or from the same channel under another workspace of its Enterprise Grid. The first two are identified by `slack_channel_id`. The third is identified by Slack's own `workspace_id` and `channel_id` inside a `slack` field. Each of those ID fields always has a value. In the Claude Tag API (beta, Claude Enterprise only), the matching source types are `slack_channel`, `slack_parent_channel` and `slack_grid_channel`, in that order.